Something to look at, programs to use, code that performs each click, and a program that relays messages all have to exist before Claude can operate a desktop, and the whole setup must be sandboxed to keep work with applications and websites safe. In Claude's computer use tool, these needs map to a virtual display and a desktop environment, preinstalled applications, tool implementations, and an agent loop. Together the five parts form the sandboxed computing environment, which the developer provides and controls when declaring `computer_toolset_20260801` in a Claude API request.